**Seeing what Code Review costs each day**

To learn how much Code Review billed on a given day, and how that amount divides according to what started the reviews, there is a chart for the purpose. It arrived with Claude Code 2.1.359 on January 5, 2027. You find it on the Code Review analytics page, inside the cost card.